`unsupportedRequestBehavior` is the TypeScript spelling, and `unsupported_request_behavior` the Python spelling, of an option on the SDK helper for message threads (beta). Set to `"continue_unthreaded"`, it tells the helper what to do if the Claude Messages API refuses threads: send without the `thread` request field instead. Such a refusal can happen for an organization with HIPAA readiness enabled, for example. The helper requires TypeScript SDK 1.2.0 or Python SDK 2.2.0, or later.

```typescript
const thread = client.beta.messages.thread({
  model: "claude-opus-5-6",
  max_tokens: 16000,
  unsupportedRequestBehavior: "continue_unthreaded",
});
```